The `migrate` subcommand of the `claude-api` skill moves a codebase to a newer Claude model, and the same prompt can ask it to re-tune effort:

```text
/claude-api migrate this code base to the latest Claude Opus model and re-tune effort
```

Effort calibration in a migration means recommending an `output_config.effort` starting point for the target model. The skill ships with Claude Code and loads the documentation for your project's language as it guides the work.